Only one beta header is required for thinking titles on the Claude Messages API: `thinking-display-titles-2026-12-01`. A beta header gives a request access to experimental features and new model capabilities before they become part of the standard API. This one enables the short status lines that stream while Claude thinks, and it must be sent with each request. In the Python SDK it goes in the `betas` argument of `client.beta.messages.stream`:

```python
betas=["thinking-display-titles-2026-12-01"]
```

Setting `display` to `"titles"` without the header returns a 400 error.